An engineer at a water consultancy has 12 CSV files open, one per pump station, each with a year of flow readings. A client wants to know whether any station ever ran above its design capacity, and when. Scrolling through every sheet by hand would take the afternoon.

A question that needs math across many files is a job for code, and the code execution tool in the Messages API is how Claude does it. Claude writes Python, runs it in a container on Anthropic's side, and answers from the printed results. The engineer uploads each CSV with the Files API and references each returned file ID in a `container_upload` block beside the question.

In a September 2026 demo of this task, built around a fictional consultancy named Meridian, Claude Sonnet 5 (`claude-sonnet-5`) reported that Station 7 exceeded its 600 L/s capacity twice, in April and May 2025. Results may differ on newer models.